`--admin` widens an `ant` CLI sign-in on Claude Platform by adding the `org:admin` scope to the scopes that the sign-in already requests. A usual sign-in works in one workspace, whereas this one can make changes across the organization.

```bash
ant auth login --profile admin --admin
```

The command also makes `admin` the CLI's active profile, and your other shells use it too. Clients there that rely on the active profile, such as `ant` itself, can run as an admin until you switch back, so the cleanup after admin work has to restore the earlier profile.